# How to Add Inspection Steps to a Claude Video Agent's System Prompt

This guide is for an agent, built on Claude, that creates videos and posts them to social media. Complex workflows like this one gain the most from *environment inspection*, meaning steps in which Claude observes the results of its own work.

## 1. List what the agent has to do

A video agent might need to:

- generate video content using various tools
- verify the quality and timing of the output
- check that audio and visual elements align correctly
- confirm that posting to the social platforms succeeded

Only the first item is production. The other three are checks on results.

## 2. Write inspection instructions into the system prompt

You can guide Claude to inspect its environment through the agent's system prompt. Name the tool to use and the purpose of each check:

```text
Use the bash tool to run whisper.cpp and generate caption files
with timestamps to verify dialog placement.

Use FFmpeg to extract screenshots from the video at regular
intervals to confirm visual quality.

Check file sizes and formats before attempting uploads.
```

## 3. Know what each instruction covers

The first instruction addresses dialog. Running whisper.cpp through the bash tool yields captions with timestamps, and Claude can read those to verify that spoken lines are placed where they belong.

The second addresses the picture. FFmpeg pulls still frames from the video at regular intervals, giving Claude images from which to confirm visual quality.

The third comes just ahead of publishing. Claude looks at each file's size and format first, and attempts the upload afterward.